A Claude Code mod that needs the actual fill level of the context window does not have to estimate it. Calling `$.session.usage()` returns a `context` value whose `window` gives the size of the context window for the session's model, whose `tokens` gives the input tokens behind the last response (uncached, cache-written and cache-read counted together), and whose `percent` divides the second by the first. Reading these fields once each main-loop turn has ended is how the Token Weather mod in anthropics/claude-code-playground gets the figures for its band above the prompt.